In the Claude Compliance API, the `anonymous_mobile_login_attempted` activity records that an anonymous mobile login was attempted. It is one of the activity types returned by `GET /v1/compliance/activities`. The object consists of `type`, `actor` and the optional fields `id`, `created_at`, `organization_id` and `organization_uuid`.

```
GET /v1/compliance/activities?activity_types[]=anonymous_mobile_login_attempted
```